At a university, Hannah maintains a cleanup job that drops former research assistants from their lab groups at the end of each term. She is about to add several more groups to its list, and some of them were set up automatically by the university's identity provider.

Those groups need to stay off the list. Her job uses the Claude API's Remove RBAC Group Member endpoint, `DELETE /v1/organizations/rbac_groups/{rbac_group_id}/members/{user_id}`, part of the RBAC Groups API that only Claude Enterprise organizations can use. An RBAC Group provisioned by an identity provider has the source type `"scim"`, and its membership cannot be modified via the API. The endpoint therefore cannot remove anyone from such a group. Hannah limits the job to groups whose source type is not `"scim"` and records the identity-provider groups separately as outside the job's reach.